**Running a tool in your own client for a Bedrock agent**

Sometimes the program that calls the API, not the agent, should execute a tool. Claude Managed Agents on Amazon Bedrock (beta) supports this by delivering each call to the client as an event, which also tells the client its next step. The event's name is `agent.custom_tool_use`, and a tool that works this way is called a custom tool. It is one of the entry kinds allowed in an agent's `tools` array.